`GET /v1/organizations/analytics/usage_report`, titled Get Token Usage Over Time, is a legacy Claude Enterprise analytics endpoint in the Claude API. It returns an organization's token usage across a date range, split into time buckets of one minute, one hour or one day. Each bucket can also be broken down by one or more `group_by[]` dimensions, such as product or model. The request below asks for daily buckets with a row per model.

```http
GET /v1/organizations/analytics/usage_report?starting_at=2026-03-01T00:00:00Z&bucket_width=1d&group_by[]=model
```